**The `archived` and `unarchived` tag key actions**

`archived` and `unarchived` are two values of the `action` field on `claude_project_tag_key_updated`, the activity that Anthropic's Compliance API (`GET /v1/compliance/activities`) records when a tag key for Claude projects changes. `archived` means the key can no longer be given a new value on a project, although projects keep the value they already have. `unarchived` means the archived key is active again. An archiving event contains these fields, among others:

```json
{
  "type": "claude_project_tag_key_updated",
  "action": "archived"
}
```